Google Cloud's two options for Claude, Claude Models on Google Cloud (Anthropic managed) and Claude Models on Google Cloud (Google managed), are identical in their coverage of classifier refusals, the declines issued by safety checks on requests and responses. Each lists the Messages API as Available for Claude Fable 5.2, 5.1 and 5, Claude Mythos 5.2, 5.1 and 5, Claude Opus 5.6, 5.5 and 5, Claude Sonnet 5.6 and 5.5, and Claude Haiku 5.5. The same twelve models make up the list for Microsoft Foundry (hosted on Anthropic).